**Update Federation Rule: invalid references and archived rules**

Update Federation Rule, the Claude API endpoint at `POST /v1/organizations/federation_rules/{federation_rule_id}`, checks what a request refers to. Service accounts and workspaces referenced in the update must exist in your organization, and an invalid reference is rejected with a 400 error. The endpoint also returns 400 when the workload identity federation rule is archived. Archived rules cannot be updated, so create a new rule instead.